Claude Desktop, when connected to Claude for Government, can warn ahead of time that it may stop connecting to certain older servers. This advance warning reaches users in one of two forms. It may be a notice with the wording "Claude may stop connecting to some older servers", or it may be a window whose title is **Some servers may need an update**. The steps to take are covered under Notice about older servers.